# How to let Claude keep working during a long build on the Messages API

A build that takes several minutes normally leaves Claude unable to reply to the user or do other work until the build ends. Async tools, a stable feature of the Claude Messages API, remove that pause: your application answers the call immediately and delivers the real output later. The steps below assume `claude-opus-5-5`, one of the supported models, and a custom build tool.

1. **Declare the wait tool.** Add it to `tools` beside your build tool. Your application is the one that answers it.
2. **Start the work.** When Claude's response contains a `tool_use` block for the build, launch the build in your own system.
3. **Answer at once.** Send a `tool_result` block with `status: "running"`, which tells Claude that the call is still open.
4. **Record the call.** The API doesn't report which calls are running, so keep your own list. It reads a call's state from the conversation alone.
5. **Handle what comes next.** Claude can make other calls and reply to the user. With nothing left to do or say until a result arrives, it calls the wait tool, or it can end its turn. The build's call stays running in both cases.
6. **Do the waiting yourself.** No connection stays open during a wait, and the API measures no timeout.
7. **Send the outcome.** When the build returns its output, put it in another `tool_result` block in a later message, and Claude answers.

Plan safe handling of async tool output before writing this loop. It matters when a tool returns text from outside your control, and most of all when a tool takes a risky step such as a deploy or a payment.